A travel agency's agent works in two places: an airline website and a desktop ticketing terminal. Its code routes requests from Claude Opus 5.5 by action name alone, so a capture meant for the webpage sometimes grabs the desktop instead.

The request declares both the browser use tool and the computer use tool (`computer_toolset_20260801`), and these toolsets share member names such as `screenshot` and `key`. The `toolset_name` field tells them apart. To pick out desktop calls in Python, loop over `response.content` and test both the block type and the toolset:

```python
for block in response.content:
    if block.type == "tool_use" and block.toolset_name == "computer":
        content = handle_computer_action(block.name, block.input)
```

`handle_computer_action` stands for the agency's function that performs a desktop action, given the member name and its input. Calls to any other declared tool, the browser toolset included, need separate routing.